**Runbook: a model change breaks requests that set `budget_tokens`**

*Trigger.* Someone edits the model ID in a service that calls the Claude API, and requests that used to work now fail with a 400 `invalid_request_error`:

```text
"thinking.type.enabled" is not supported for this model. Use "thinking.type.adaptive" and "output_config.effort" to control thinking behavior.
```

*Step 1: read the message.* The other extended thinking errors (a budget under the minimum, a budget not less than `max_tokens`, a budget larger than the context window, and forced tool use) share the same 400 status and error type. Only the text above means that the selected model has no extended thinking. Adjusting the budget number won't resolve it.

*Step 2: compare the model ID with the supported list.* Extended thinking, the setting that assigns Claude a fixed thinking budget through `budget_tokens`, is supported on these models:

- `claude-opus-4-5-20251101`
- `claude-opus-4-6`
- `claude-sonnet-4-6`
- `claude-haiku-4-5-20251001`
- `claude-mythos-preview`

*Step 3: migrate the request.* Move it from `budget_tokens` to adaptive thinking and effort. As the message says, the thinking type becomes `adaptive`, and `output_config.effort` controls thinking behavior.

*Step 4: list the remaining callers.* Extended thinking is a deprecated setting for earlier models, meant for cases where adaptive thinking isn't available. Search the codebase for `budget_tokens`, note which model each call uses, and mark the calls that can make the same move to adaptive thinking and effort.